A shared library that Ingrid maintains wraps the TypeScript Agent SDK for several teams, each running a different Claude Code build. It is full of code that splits `claude_code_version` on dots and compares the numbers to guess what the CLI supports.

Feature detection is available through the `capabilities` array on `SDKSystemMessage`, the initialization message. The array names the protocol behaviors that the Claude Code CLI implements, so Ingrid can test for a behavior instead of comparing version strings:

```typescript
if (message.type === "system" && message.subtype === "init") {
  const hasReceipts =
    message.capabilities?.includes("interrupt_receipt_v1") ?? false;
}
```

The array is an open set. Her code should ignore values it does not recognize and check for the specific capability whose behavior it relies on. The field requires Claude Code v2.1.205 or later and is absent on earlier CLIs, which is why the check uses optional chaining.